**Q: I was just made a Claude Tag admin at my company and I'm new to all this. Am I allowed to change the instructions Claude follows in our Slack channels, and which model it uses? Someone also mentioned on-call.**

Yes to all three. As a Claude Tag admin, meaning your custom role on the Enterprise plan includes the **Claude Tag Admin** permission, you can edit workspace and channel settings at `claude.ai/admin-settings/claude-tag`. Custom instructions and the default model are among those settings. On-call setup has its own address, `claude.ai/oncall`, and the permission lets you open it.

A few settings still need an Owner, including the **Allow direct messages** toggle and the **Channels Claude can search** setting.